**Wrapping up a restore and finding post-backup data**

What clients wrote after the backup is still available following a self-hosted Claude Managed Agents restore: it sits in the database with the `_upgraded` name ending, which can be dropped when that data is no longer needed. Applications come back only after a test succeeds, namely a session with an unpaused agent running a command. Scheduled deployments that you paused are left to their creators, who unpause the ones they want. Deployments using the Files API also check which files have lost their contents, by running:

```
cma-server files audit
```